Required properties in Claude JSON outputs, the structured outputs mode that returns JSON matching a schema, come back in the same sequence as the schema's `properties`. That ordering does not extend to everything else. With most schemas, an optional property may land at any position in the object. Inputs to strict tools, meaning tools with `strict: true`, have no fixed sequence at all, and their properties can arrive in any order. For these reasons, application code should look values up by key and should not rely on position.